**Q: I've got a Mac at home and a Windows laptop for work. What's the one-liner to get the current Claude Code on each?**

Use the native installer with no argument, which installs the latest version by default. The command depends on the system and shell.

macOS, Linux, or WSL:

```bash
curl -fsSL https://claude.ai/install.sh | bash
```

Windows PowerShell:

```powershell
irm https://claude.ai/install.ps1 | iex
```

Windows CMD:

```batch
curl -fsSL https://claude.ai/install.cmd -o install.cmd && install.cmd && del install.cmd
```

On the Windows laptop, check the prompt before choosing: `PS C:\` means PowerShell, and `C:\` without the `PS` means CMD. After the installer finishes, open a new terminal window and run `claude --version`, which prints a version number when Claude Code is working.